Before approving a pilot, a product manager for an online bookshop asks for a complete list of what the hosted shopping assistant can look up or change in the store.

The list comes from storefront-mcp-server in the anthropics/commerce-agents repository, the MCP server that a hosted shopping agent on Managed Agents calls. It serves 13 tools. Nine are reads: `search_products`, `get_product_details`, `get_cart`, `get_preferences`, `recall_memories`, `get_orders`, `get_order_status`, `search_policies` and `get_fulfillment_options`. Four are writes: `add_to_cart`, `update_cart_item`, `remove_from_cart` and `save_memory`.

For her review, the writes are the ones that change something: three alter the cart and one saves a memory. The count matches the agent's manifest, `shopping-agent/agent.yaml`, which lists 13 storefront tools alongside 5 skills and 7 presentation tools.